Downgrading `acme/firmware` so that Claude can view it but no longer edit it is the goal at an e-bike manufacturer. A request that only adds it to the read-only list is refused.

The Claude Tag API (beta; Claude Enterprise organizations only) doesn't let a Bundle's repository entries overlap. When Update Bundle Repositories receives one list, an added entry can't cover a repository that the Bundle holds in the other list. A move needs both lists in the same request:

```json
{
  "repositories": ["acme/dealer-portal"],
  "read_only_repositories": ["acme/firmware"]
}
```

Two related rules apply. The read-only list can't name a repository that the same request's write access list covers, so `acme/*` for write access conflicts with a read-only `acme/firmware`. The write access list also can't hold both `owner/*` and a repository of that same owner.